Marketing at a bakery chain has rebranded, so a developer changes the display name of the skill that formats allergen labels. `terraform plan` then stops with an error, although she deleted nothing.

The Anthropic Terraform provider is guarding the skill. Changing `display_name` on an `anthropic_skill` replaces the skill, which deletes all of its versions. While a resource's `deletion_protection` argument is on, the provider raises an error instead of destroying or replacing it, so a plan containing such a change fails.

The same guard covers removal. If `terraform destroy`, or a resource block deleted from the configuration, would destroy a protected resource, the plan fails and nothing is destroyed.

If she really wants the replacement, she restores the old name, applies `deletion_protection = false` on the skill, and changes `display_name` in a later apply.